After months of letting every department tinker with AI, a chief information officer has more projects than he can track and asks what comes after open experimentation. World Wide Technology (WWT) reached that point with Claude. With hundreds of uses running, WWT's stated next step in Anthropic's case study was to focus on the ones that deliver the most value to WWT and its customers. Marc DeSantis, Senior Director responsible for WWT's AI Center of Excellence, said: "This has been a year-long hackathon, for lack of a better term." He continued: "Now we're trying to figure out what levers we pull, what constraints we put in place, and what kind of governance we add to really focus on the efforts that are providing the most value to the organization." Those uses had come from the bottom up, after WWT gave employees Claude and encouraged them to experiment.